# Troubleshooting: project data remains after `claude purge`

**Symptom.** A command printed a credential during a Claude Code session. The value was written to the unencrypted transcript, `~/.claude/projects/<project>/<session>.jsonl`, where only OS file permissions guard it. You ran `claude purge` on the project to delete its transcripts, yet some files connected with the project are still on the machine.

**Cause.** `claude purge` deletes the state that Claude Code holds for one project, and several locations fall outside it.

- **Pasted or attached images.** They are stored in Claude Code's temp directory, which the purge doesn't touch. The retention sweep, Claude Code's age-based cleanup, removes them after they pass `cleanupPeriodDays`.
- **Session scratchpads.** A scratchpad is the per-session directory where Claude puts temporary files such as helper scripts and drafts. It sits in the same temp directory, so it survives a purge as well.
- **`~/.claude/shell-snapshots/` and `~/.claude/backups/`.** Neither is project-scoped, so both are skipped. The plan output carries a warning about each, and old `.claude.json` snapshots in `backups/` may still include the entry of the project you purged.
- **Heap snapshots.** The `/heapdump` command writes `.heapsnapshot` files, which can hold the full conversation and any credentials that the process held.

**Fix.** If anyone ran `/heapdump` on the machine, delete the `.heapsnapshot` files by hand, because both the purge and the retention sweep leave them in place. To find a session's scratchpad, ask Claude for its exact path. The temp directory is `/private/tmp/claude-<uid>/` on macOS, `%TEMP%\claude\` on Windows, and `/tmp/claude-<uid>/` on Linux, or `$TMPDIR/claude-<uid>/` when `$TMPDIR` is set.